**One shared config sets fast mode for our Messages API calls, our Managed Agents, and a Foundry deployment. How does that split up for Claude Fable 5.2?**

It becomes three cases.

- **Messages API requests:** keep `speed: "fast"` only on a platform or hosting option where fast mode is listed as available for the model you're moving to. The Claude API is one for Claude Fable 5.2. Re-baseline cost against fast mode prices there. On any platform or hosting option that isn't listed, delete the setting.
- **Claude Managed Agents:** remove `speed: "fast"`.
- **Claude in Microsoft Foundry:** this is the exception. For deployments hosted on Anthropic, fast mode has its own model ID, so drop `speed: "fast"` and send requests to a `claude-fable-5-2-fast` deployment.